Over a weekend, a hotel chain's booking reports started loading again without anyone touching them. The technical support specialist who had passed the problem to engineering on Friday is tempted to close the ticket with a one-word note and move on.

Anthropic's customer-support plugin includes a skill called customer-escalation, which packages support issues for engineering, product or leadership. It treats a problem that disappears by itself as a valid reason to de-escalate, that is, to take the issue back down from the team that received it. The permission comes with a condition, written as "The issue resolves itself (but still document root cause)."

So the specialist may stand the escalation down, but a one-word note is not enough. The cause of the reporting failure should still be written up, even though nobody had to ship a fix.